**Modelling a wedding seating plan**

A wedding planning site wants Claude to turn a couple's notes into a plan in which hosts and guests share one person definition and meals come from a fixed menu. A further idea lets each guest contain a plus-one defined as another guest.

Schemas for structured outputs in the Claude API can use the types object, array, string, integer, number, boolean and null, together with `enum`, `const`, `anyOf`, `allOf` and `$ref`/`$defs`. That covers the shared definition and the menu:

```json
{
  "type": "object",
  "properties": {
    "host": {"$ref": "#/$defs/person"},
    "guests": {"type": "array", "items": {"$ref": "#/$defs/person"}}
  },
  "additionalProperties": false,
  "$defs": {
    "person": {
      "type": "object",
      "properties": {
        "name": {"type": "string"},
        "meal": {"type": "string", "enum": ["fish", "beef", "vegan"]}
      },
      "additionalProperties": false
    }
  }
}
```

Recursive schemas and complex array constraints are not supported, so the plus-one becomes a plain name string.